To recognize the payload of a Zoom Meeting SDK signature, look for a common pattern of six field names. The meeting number appears as `mn`, alongside `sdkKey` and `role`, and the set is rounded out by `iat`, `exp` and `tokenExp`. This typical list is recorded in the Zoom plugin's Meeting SDK Signature Playbook, part of a partner-built Claude plugin in the GitHub repository anthropics/knowledge-work-plugins.